**Q: The Canopy plan describes entities twice, once as Zod code and once as lists of fields. Which one is the coding agent supposed to trust, and can it write its own types?**

The Zod code is the authority. The Canopy build plan in the archived `anthropics/riv2025-long-horizon-coding-agent-demo` repository states that the canonical type definitions for its core data entities are the Zod schemas in `shared/src/schemas/`. The field-by-field descriptions that follow provide human-readable context only. On writing its own types, the plan's instruction to the coding agent is: "When writing code, ALWAYS import types from @canopy/shared — never redefine them." Both the frontend and the backend import their types from that shared package.